Because Steps 0 and 1 have already run, a user who moves from research to protocol drafting begins the full workflow at Step 2, and the mode changes to `execution_mode = "full_protocol"`. The alternative is to exit and read the saved summary. Both choices appear under a "RESEARCH COMPLETE" message that counts the similar trials and FDA guidance documents found and names the recommended pathway and study design. That message ends Research Only mode in the clinical-trial-protocol-skill from Anthropic's anthropics/life-sciences repository.